**Where the workspace goes when fetching Claude batch results on each cloud**

Pointing a Message Batch results request at a workspace works differently in the two cloud examples. For Google Cloud (Anthropic managed), the project and workspace are path segments:

```text
https://claude.googleapis.com/v1/projects/$ANTHROPIC_GOOGLE_CLOUD_PROJECT/locations/global/workspaces/$ANTHROPIC_GOOGLE_CLOUD_WORKSPACE_ID/invoke/v1/messages/batches/$MESSAGE_BATCH_ID/results
```

For Claude Platform on AWS, the URL contains a region and batch ID but no workspace, so the value travels in a request header named `anthropic-workspace-id`:

```bash
-H "anthropic-workspace-id: $ANTHROPIC_AWS_WORKSPACE_ID"
```